**Q: Signing in with Claude on a connector: what do I register, and how does my server prove who it is?**

You register an OAuth app. Signing in with Claude (beta) requires one, and you create it in your own Claude Console organization on the Claude API, where you have the Admin role.

Your server then authenticates as that app in one of two ways: with a client secret or with a signed JWT. The arrangement follows OpenID Connect (OIDC), in which Anthropic is the OpenID provider and your authorization server is the client. That server sends its sign-in request to `auth.claude.com` and ends up with a signed ID token for the person. Use the same OAuth app for your product and for your connector.